**Q: Layout of the On-Call Kit's test-failures reference?**

`skills/triage/references/test-failures.md` in Anthropic's On-Call Kit (`anthropics/oncall-kit`) is a worked-example playbook for triaging CI test failures, and it has five sections in this order:

1. **Symptoms** lists the patterns that the file covers.
2. **First checks** gives ordered investigation steps.
3. **Correlation table** holds "if you see X and Y, it means Z" rows.
4. **Known causes** points to tagged entries in `lessons.md`.
5. **Escalation** says what warrants a page and what warrants only a business-hours ping.

The content under those headings is fictional and meant to be replaced. The Mine phase of `oncall-setup` drafts a team's real references in this same structure.